Rule verdicts in the code-modernization plugin for Claude Code end up in one place, whether they come from the `modernize-review` command or from `/modernize-review-pane`, the review deck of the live progress pane. New answers are merged in, and an existing entry stays as it is unless a fresh answer replaces it. At the top level sit `system`, `version` (set to 1) and `reviews`. Under `reviews`, each rule id such as `RULE-004` maps to `verdict`, `at` (an ISO time), `title` and an optional `note`. That shared file is `analysis/$system/RULE_REVIEWS.json`.